**Q: Writing one startup script for the `ant` worker that our Linux and Mac developers will share. What should it do about the working directory?**

Create a writable directory first, then name it with `--workdir`. The `ant` CLI worker for self-hosted Claude Managed Agents (beta) downloads skills to that directory, and tools read and write files there. Without the flag, it uses the current directory (`.`). Either way, the directory must exist before the worker starts.

Avoid `mkdir /workspace` in a shared script. The macOS root volume is read-only, so `mkdir` can't create that path. A `workspace` directory in the home directory works instead:

```bash
mkdir -p "$HOME/workspace"
ant beta:worker poll --workdir "$HOME/workspace"
```

When you use a directory other than `/workspace`, update the agent's system prompt so Claude can locate the skill files.